Google Cloud's Agent Platform, formerly Vertex AI, is the Claude Code deployment option that is best for GCP-native deployments. It is billed pay-as-you-go (PAYG) through GCP and is available in multiple GCP regions. Claude Code authenticates with GCP credentials. Cost is tracked in GCP Billing, and the enterprise features are IAM roles and Cloud Audit Logs.